**Q: We have a cert expiry alert on the first host of our Docker Compose MCP tunnel (Claude Enterprise). Since that's where renewal happens, one alert covers us, yes?**

One alert isn't enough. Each added host holds a copy of the first host's server certificate. When the setup component issues the certificate, only the first host renews it, about every 60 days, and an added host keeps its old copy until you replace it. The first host can therefore look healthy while a copy elsewhere runs out, and requests through the tunnel fail when that copy expires.

Set an alert on the certificate expiry date of every host, and copy the new `data/tls.crt` and `data/tls.key` to each added host after each renewal or new CA.